Playground, part of the Claude Console, changes in any workspace that uses a customer-managed encryption key (CMEK) on Claude Platform. Its **History** and **Share** features are turned off in that workspace. New prompts and the responses to them aren't saved in the browser there either.